The HIPAA Implementation Guide is Anthropic's reference for HIPAA readiness requirements, covered features and the points to confirm with an Anthropic account representative. For Claude Platform on AWS it complements two other references to check before enabling the setting: the feature eligibility table and the list of what HIPAA readiness does not cover. The review matters because enabling is permanent, and an administrator can't disable it afterward. HIPAA readiness applies to the whole organization and isn't inherited from another Anthropic organization.